**What goes into the bid/no-bid score?**

Step 2 of the `customer-inquiry-intake` process in Anthropic's Claude for Manufacturing plugin scores the recommendation on three inputs:

1. **Capability**, taken from the plant's capability profile: how far inside or outside the plant's demonstrated envelope the job sits.
2. **Constraint violations** found in the step 1 check of the request against that profile: how many there are, how severe they are, and whether each has a plausible workaround.
3. **Actual cost on comparable prior jobs**, drawn from closed work orders in the ERP, which is NetSuite or Infor M3.

The estimator's own priorities set the weighting among the three, where those priorities are known.